`forceLoginMethod` set to `"gateway"` by a managed source on the machine changes what Claude Code accepts as a sign-in. A leftover login, an API key, and a credential from `apiKeyHelper` (the setting that runs a command to produce a credential) no longer count. Two kinds of session don't need the cloud gateway sign-in: one that selects a cloud provider through `CLAUDE_CODE_USE_BEDROCK` or a similar environment variable, and one whose host app supplies the provider, such as Claude Desktop on 3P.

```json
{
  "forceLoginMethod": "gateway"
}
```